**Q: With the read block on in Claude Code, shell commands prompt but the file tools just refuse reads outside the working directories. Have I got that right under sec-default?**

You have. The read block, `permissions.blockReadsOutsideWorkingDirectories`, is one setting the engine names on an ask, and it has two asks. One is about a shell command that reads outside the working directories. The other, while the block is on, is about a command the model wants run outside the sandbox, since the sandbox is what holds its reads in. The file tools refuse such a read outright. Under the sec-default mod, which stops a person's plugins from loosening `tool.check` verdicts, that deny holds as it is.